**Timeline walkthrough: reading three turns of a routed Claude API conversation**

A travel-planning agent uses preserved thinking, so each request replays earlier `thinking` blocks. The Claude API first checks that the current model can read a block (the model check) and then that the conversation before it is unchanged (the prefix check).

| Turn | Model | What the application did | Edit reported |
|---|---|---|---|
| 7 | Claude Fable 5.1 | Normal request | None |
| 8 | Older fallback model | Rebuilt `system` to name the last responder; removed one thinking block from the middle of the history | None |
| 9 | Claude Fable 5.1 | Reused turn 8's prompt logic and history | Yes |

**Turn 9 is where the report lands, and turn 8 is where the damage was done.** An edit made at a downgrade is reported only when Claude Fable 5.1 next takes a turn, so the investigation should step back to the switch.

**Two edits rode along with the switch.** A prompt keyed to the last responder is a re-rendered system prompt that outlasts the switch; a fallback banner or a re-rendered tool list belongs to the same family. The removed block is a second fault, because thinking must never be stripped when models change. Breaks of this kind carry the names `system_rerendered`, `tool_set_changed`, `tool_schema_changed` or `predecessor_missing`; the first and last fit the two edits here.

**A separate loss may also sit at turn 8.** If the fallback model cannot read Claude Fable 5.1 blocks, that turn ran without the earlier reasoning. This is `model_binding_mismatch`, which traces to fallback code, router code or a model ID chosen per turn. It is reasoning lost by routing, and repairing the two edits does not remove it.